A chat backend written with the Anthropic TypeScript SDK may serve many conversations from one client and want the OpenTelemetry tracing of each call to carry the right conversation ID. The ID can be supplied call by call. It stays out of the body and travels in the request options that follow the body, under `openTelemetry`, as `conversationId`.

```typescript
await client.messages.create(
  {
    model: "claude-opus-5-6",
    max_tokens: 1024,
    messages: [{ role: "user", content: "Summarize the open issues" }],
  },
  { openTelemetry: { conversationId: "conv_42" } },
);
```